# Launch memo: moving a coding agent to `claude-sonnet-5-6`

**To:** the agent team
**Subject:** thinking prefix check work required before release

`claude-sonnet-5-6` has preserved thinking, and the Claude API checks that nothing before a returned thinking block has changed. A failed check can stop a conversation with the 400 error "The block is bound to a different conversation". Two pieces of work remain, and both use `anthropic-beta: thinking-binding-controls-2026-08-01`.

**Build-time test.** It must run through our own client, in two phases. We first introduce a change on purpose in a session where Claude thinks, with `thinking.block_binding.prefix_mismatch_behavior` at `"drop_block"` so that every invalid block is listed and not just the first. We then take the change out and run real sessions with `"error"` on each request, which turns any change our code makes into a failed build. Our current fixtures are plain back-and-forth turns, which don't reach the code at risk. We need sessions that compact, add tools late, change instructions, switch models, or resume.

**Production handling.** There are two options:

- *Log and handle.* Send the header and `"error"` on all requests, making a failure a 400 on every model. On that error, log it, switch the affected conversation alone to `"drop_block"` for its remaining requests, save that choice with it, and send again once. The conversation carries on.
- *Leave `prefix_mismatch_behavior` unset.* We would then have to watch production traffic for failing thinking that reached Claude.

The recommendation is to log and handle, with this request body as the default:

```json
{
  "thinking": {
    "type": "adaptive",
    "block_binding": {
      "prefix_mismatch_behavior": "error"
    }
  }
}
```